Scripts that run for a long time against the Claude API can outlive the OAuth token they were started with. The token is short-lived, and handing it over in an environment variable means it won't be auto-refreshed. The remedy is to fetch the credential again ahead of expiry, using the `ant` CLI command that performs a refresh on its own when one is needed: `ant auth print-credentials`.